Every request that should count toward a specific end customer needs that customer's user profile ID attached. On Claude Models on Google Cloud (Anthropic managed), the ID rides in a request header, and Claude Platform on AWS handles it the same way. SDK users supply the ID through the user profile argument and the SDK fills in the header. Its name, if you inspect the outgoing request, is `anthropic-user-profile-id`.